Removing a worktree can discard work, and approving "allow all edits" permits deletes as well as edits. Both consequences became visible to the person approving an action in Claude Code 2.1.336. In that release, the VS Code extension's permission prompts began showing a warning ahead of a worktree removal that would throw work away, and the "allow all edits" option began saying that deletes are included.